**`platform_agent_session_resource_updated`**

`platform_agent_session_resource_updated` is an activity type returned by the Claude Compliance API's activity feed, `GET /v1/compliance/activities`. It records that a resource attached to an agent session was updated. Two string fields identify what was affected: `resource_id` names the updated resource, and `session_id` names the agent session that the resource belongs to. The example shows those fields only.

```json
{
  "type": "platform_agent_session_resource_updated",
  "resource_id": "resource_01HX...",
  "session_id": "session_01HX..."
}
```